**I'm new to putting Zoom meetings inside an Unreal project. My guess is that I authenticate first and only then join a meeting. Have I got that right, and does anything come even earlier?**

You have the order right, and one step does come earlier. According to the Unreal lifecycle workflow guidance in the Zoom plugin for Claude (`partner-built/zoom-plugin` in Anthropic's knowledge-work-plugins repository), a Zoom Meeting SDK integration in Unreal begins by initializing the plugin/wrapper while the project starts up. After that, it initializes the SDK and authenticates through the JWT/signature path. Joining or starting a meeting follows those two stages, as the third step in the sequence.